Deleting a review's cloud session, or switching to another Claude account or organization after launch, leads Claude to report in Claude Code that the session wasn't found. Stopping or archiving that session on claude.ai while the review is unfinished produces a different report, namely that the review was stopped. The wording therefore points to what happened. Both messages come from tracking an ultrareview, the research preview feature run as `/code-review ultra`.